After a product idea was cancelled, a designer named Ilse deleted the long chat in which she had planned it. An hour later she wonders whether Claude will keep treating the idea as current. Her studio uses Claude's legacy memory experience, still in place for a small number of Team and Enterprise organizations.

Deleting the chat was the right step. Legacy memory is retained under existing chat data retention policies, and deleted conversations are removed from the memory synthesis, the summary of insights Claude builds from chat history. The update happens within 24 hours of a conversation being created, modified or deleted, so an hour may be too soon.

Two further rules apply. Data exports include all memory data, and Enterprise data retention policies apply to chat search and incognito chats.